**Reading the permission mode, MCP servers and loaded plugins from a mod**

A Claude Code mod, meaning extension code in a plugin, can look up the permission mode, the permission rules, the MCP servers, terminal focus and which plugins are loaded. All of this information is read-only. It is exposed as `$.state` values under `plugin: "engine"`, which arrived with version 2.1.333 on November 30, 2026.